**Isometric plugin for Claude: how many tools, and what are they called?**

The Isometric plugin's listing in the Claude marketplace shows 13 tools:

```
how_to
isometric_docs_get
isometric_docs_list
me
openapi_documents_get_object
openapi_documents_list_objects
protocols_analyze
protocols_get_content
protocols_get_metadata
protocols_list
skills_get
skills_list
submit_feedback
```

Most of the names share a prefix. Two begin with `isometric_docs_`, two with `openapi_documents_`, four with `protocols_` and two with `skills_`. The remaining three stand alone: `how_to`, `me` and `submit_feedback`. Isometric, the company behind the listing, describes itself as the agentic certification platform for the industrial economy.